**Need a quick map: which Inference hooks setting controls which event?**

Inference hooks (Claude Enterprise) send three kinds of events to your AI security server, the HTTPS service that returns allow or deny verdicts. Each event depends on organization settings:

| Event | Settings that must be on |
|---|---|
| `prompt` | **Check prompts and tool calls** |
| `tool_call` | **Check prompts and tool calls** and **Validate tool calls** |
| `file` | **Check files** |

**Check prompts and tool calls** is on by default. `tool_call` is the one event that needs two settings, so **Validate tool calls** alone isn't enough. The `file` event belongs to file checks, which are in beta and cover only some uploads on claude.ai.